Claude in Amazon Bedrock exposed the Messages API at the endpoint `/anthropic/v1/messages`, and on April 16, 2026 it became open to every Amazon Bedrock customer. Two models were available self-serve from the Bedrock console on that date: Claude Opus 4.7 and Claude Haiku 4.5. The offering spanned 27 AWS regions and had both global and regional endpoints.